**Our company is on Claude Team. Do we have to pick one way for Claude to browse the web, or can we run more than one?**

You can run more than one. On Claude Team and Enterprise plans, the organization decides how Claude browses the web, and there are two browsers to choose from. One is the built-in browser, which is part of the Claude desktop app. The other is Claude in Chrome, an extension for the Chrome browser. You can turn on the built-in browser alone, the extension alone, or both together. Each has its own switch, so turning the built-in browser off leaves Claude in Chrome as it was.